After an acquisition, a legal operations lead finds that her quarterly deadline list runs to dozens of trademarks and patents, too long to scan in a meeting. She produces it with `/ip-legal:portfolio --report`, from the portfolio skill in the ip-legal plugin of Anthropic's claude-for-legal repository. The skill tells Claude to offer a dashboard when a report lists more than about 10 assets, or any time the user asks, so a colleague with a shorter list can request one too.

The offer is shaped for this report and covers three things:

- counts by registration status: live, in grace, lapsed and pending
- a deadline timeline
- a sortable portfolio table with jurisdiction, type and next-action date

The general rule for such offers sits in the plugin's CLAUDE.md under `## Outputs → Dashboard offer for data-heavy outputs`.